`savedKept: "install_records_unreadable"` appears in the `claude plugin uninstall --json` result when Claude Code removed a plugin from a scope and then couldn't read the list of installed plugins back. The uninstall still succeeds. The plugin's options, secrets and data directory all stay, because the plugin may still be installed at another scope. The message lists what stayed and explains how to delete it. The `savedKept` field requires Claude Code v2.1.282 or later.